**Writing the renderer for advisor messages in Managed Agents. Edge cases to cover?**

Three apply to the advisor, the model a Claude Managed Agents (beta) agent consults mid-turn. First, accept both `text` and `redacted` blocks regardless of which advisor you configured. Whether advice is readable is the model's policy, and that policy can change with no change to the API. A redacted delivery looks like `[{"type": "redacted"}]`. Second, don't build a view for the advisor's thinking, because it is never surfaced. Third, if your client forwards or replays content, keep `redacted` blocks out of what it sends: an event containing one is rejected with a 400 validation error. Advisor models aren't available on Amazon Bedrock.